Before writing any integration code, Fatima, a systems administrator at an architecture firm, wants a quick terminal check that shows which permission groups exist in the firm's Claude Enterprise organization. She has an API key in an environment variable and needs the exact command.

The Claude API's List RBAC Groups endpoint answers a plain curl call to `/v1/organizations/rbac_groups` on `api.anthropic.com`:

```bash
curl https://api.anthropic.com/v1/organizations/rbac_groups \
    -H 'anthropic-version: 2026-10-21' \
    -H "Authorization: Bearer $ANTHROPIC_API_KEY"
```

The key travels as a Bearer token in the `Authorization` header. That header is wrapped in double quotes so that the shell substitutes the value of `$ANTHROPIC_API_KEY`. The other header, `anthropic-version`, is optional and carries `2026-10-21` in this call. With no query parameters, the response holds up to `20` groups. Access to the RBAC Groups API is restricted to Claude Enterprise organizations.